**Upgrade checklist: what changes when a workload moves from Claude Opus 5.6 to Claude Fable 5.2**

Teams usually make this move when a task has grown into demanding reasoning or long-horizon agentic work. Claude Fable 5.2 is built for agent sessions that run for hours, multistep deep research, and analysis carried through to a finished document, spreadsheet, or deck. Check four items before switching.

☐ **Base prices double.** Input rises from $4 to $8 per million tokens (MTok), and output rises from $20 to $40.

☐ **The cache read price per token stays level.** A prompt cache read is billed as a share of the model's base input price, and the share depends on the model. Claude Opus 5.6 uses 5%, as do Claude Opus 5.5, Claude Sonnet 5.6, and Claude Sonnet 5.5. Claude Fable 5.2 uses 2.5%, as do Claude Mythos 5.2, Claude Fable 5.1, and Claude Mythos 5.1. The standard rate for other models is 10%. Five percent of $4 and 2.5% of $8 both come to $0.20 per MTok.

☐ **Default effort rises.** The effort parameter steers how much a model thinks. On the Claude API, its default is `medium` for Claude Opus 5.6 and `high` for Claude Fable 5.2. Claude Sonnet 5.6 and Claude Haiku 5.5 also default to `medium`. A request that never sets effort therefore runs at a different level after the switch. If an older model in your comparison lists no default effort, it doesn't support the parameter.

☐ **The knowledge cutoff moves earlier.** The reliable knowledge cutoff is the date through which a model's knowledge is most extensive and reliable. Claude Opus 5.6 and Claude Sonnet 5.6 reach October 2026. Claude Fable 5.2 reaches June 2026, the same as Claude Haiku 5.5, and its training data cutoff is also June 2026.